**Practice problems: Message Batches API arithmetic, with answers**

The Message Batches API processes Claude requests asynchronously and bills input and output separately, in dollars per MTok (million tokens).

**Problem 1.** A tagging job uses 40 MTok of input and 4 MTok of output, and every prompt is short. Compare Claude Haiku 5.5 with Claude Haiku 4.5.

*Answer.* For prompts up to 100,000 tokens, Haiku 5.5 charges $0.05 input and $0.25 output, giving $2 + $1 = $3. Haiku 4.5 charges $0.50 and $2.50, giving $20 + $10 = $30.

**Problem 2.** Repeat the comparison for 200 prompts of 150,000 tokens each, with 2,000 output tokens apiece.

*Answer.* The totals are 30 MTok in and 0.4 MTok out. Prompts over 100,000 tokens fall in Haiku 5.5's upper tier, $0.25 and $1.25, five times the lower one, so the cost is $7.50 + $0.50 = $8. Haiku 4.5 comes to $15 + $1 = $16, so it is more expensive than either Haiku 5.5 tier.

**Problem 3.** Price 6 MTok of input and 2 MTok of output on Claude Sonnet 5.6, Opus 5.6 and Opus 5.

*Answer.* Sonnet 5.6, like Sonnet 5 and 5.5, is $1 and $5, for $16. Opus 5.6, like Opus 5.5, is $2 and $10, for $32. Opus 5 shares $2.50 and $12.50 with Opus 4.5, 4.6, 4.7 and 4.8, for $40.

**Problem 4.** What does that workload come to at the rate listed for Claude Opus 4.1?

*Answer.* At $7.50 and $37.50, triple the Opus 5 rate, it is $120. Opus 4.1 is retired, except on Claude Models on Google Cloud (Google managed) and Bedrock. Opus 4 has the same listed rate and is retired, except on Claude Models on Google Cloud (Google managed).